Hostinger, the web services platform profiled in Anthropic's Claude Platform case study, has a largely non-technical audience. At least half of its customer base consists of business owners and creators who are experts in their own fields but lack coding skills, design expertise and/or technical knowledge. Before the company launched Hostinger Horizons, its AI-powered website and app builder, many of these new users abandoned their projects out of frustration before they finished or launched their website or app.